`client.with_options(open_telemetry=...)` in the Anthropic Python SDK returns a copy of the client whose OpenTelemetry option is exactly the value you pass. It replaces the whole `open_telemetry` option and does not merge the new dict with the old one. To keep the existing settings, spread `**client.open_telemetry` first and then add the keys you want to change.

```python
copy = client.with_options(
    open_telemetry={**client.open_telemetry, "conversation_id": "conv_42"}
)
```